**Office and document tasks on Claude Opus 5**

Spreadsheets and presentations are both within the reach of Claude Opus 5. The model generates complex, multisheet spreadsheets with non-trivial formulas and can also work with such spreadsheets. Its slide decks come out well structured. When the output has to match a specific style or template, include that style or template in the prompt so Claude Opus 5 can follow it.